**Q: I ran `claude --worktree`, poked around, changed nothing and exited. The folder is gone. Bug?**

That's expected. When you exit an interactive Claude Code session in a worktree Claude created with git and the worktree is clean, Claude removes the worktree and its branch automatically. Clean means no changed or untracked files, no uncommitted work in checked-out submodules, and no new commits. Gitignored files such as `.env` aren't counted, so they can be lost.

Claude asks before removing a clean worktree in two cases: you named the session, or you resumed it in an existing worktree on Claude Code v2.1.359 or later. Sessions started with `--worktree --tmux` and non-interactive `-p` runs leave their worktree on disk.